Anthropic Human Review is named in two errors that can stop a workspace save with Enterprise Frontier Safeguards (beta) customer-owned storage on Amazon S3. One says the feature needs Anthropic Human Review off; the other says Anthropic doesn't offer Human Review of data in your own storage. After either, the save has changed nothing. Turning the review off has two requirements: Anthropic's approval for your organization, and an organization policy that doesn't require it.